WeInc's Copy Any Design plugin for Claude accepts several kinds of starting material. A user can share a link to any public page, a screenshot or a mock-up, and WeInc rebuilds that design for the user's business. The plugin can also bring in a design made in Claude Design, using the design's shared link.